# Briefing: what the daily-brief deployment references by path, and what by ID

**Subject.** The daily-brief quickstart in anthropics/claude-quickstarts is a Claude Managed Agents scheduled deployment made of six files applied with `ant apply`, a command of the `ant` CLI. Its `deployment.md` ties the other pieces together, mostly through relative file paths. The credential vault is the exception.

**Referenced by path.** The deployment, named "Daily brief", finds its agent and environment through neighbouring files:

```yaml
name: Daily brief
agent: ./agent.md
environment_id: ./environment.yaml
```

Memory stores work the same way. They are listed under `resources`, and each one pairs a `path` to its YAML file with an `access` level (`read_only` or `read_write`) and `instructions` addressed to the agent. The preferences store is an example:

```yaml
resources:
  - path: ./memory_store_preferences.yaml
    access: read_only
    instructions: The reader's preferences. Re-read them every run. Never write here.
```

That entry gives the agent read access only, identifies the contents as the reader's preferences, and directs it to read them afresh on each run and never write to them.

**Referenced by ID.** The vault, defined in `vault.yaml`, holds the Slack and GitHub credentials. A deployment accepts vault IDs in `vault_ids` and does not take a file reference there, so `vault.yaml` is not named by path. The repository ships the list empty:

```yaml
vault_ids: []
```

**How the list is filled.** After `ant apply` creates the vault, the script `agents/setup.sh` takes the vault's ID from `claude-lock.json` and writes it into the deployment file. An empty list is the shipped state, before that step has run.